**`audience` in a federation rule**

`audience` is a value in a Workload Identity Federation rule on Claude Platform that is checked against the `aud` claim of the JWT being exchanged. The claim must contain that value as an exact match. JWTs whose `aud` is an array pass when one of the elements is exactly equal to the rule's `audience`. A token that fails this comparison is denied with a `401` `authentication_error` and the message `Authentication failed`.